URL source blocks and the Files API were two 2025 additions for referencing content in Claude's Messages API. URL source blocks arrived on February 27, 2025 and let a request point to an image or a PDF through its URL, with no need to base64-encode it. The Files API launched in beta on May 22, 2025. It let developers upload files and then reference them in the Messages API and in the code execution tool.